Anyone who wants to read exactly what each of the seven roles is allowed to do, before a customer sets up an Amazon S3 bucket for Enterprise Frontier Safeguards (EFS), can find every role's complete policy in Anthropic's documentation. The policies appear in review-only copies of the two setup files for a customer-held bucket: the CloudFormation template and the Terraform file.